Amara does most of her game scripting in the Code tab of Claude Desktop, and its old session transcripts keep piling up. She wants anything untouched for about three months cleared out.

By default, Claude Code keeps transcripts of sessions started or last continued in the Code tab at any age, except in cases such as deleting a session in Claude Desktop. The `desktopSessionCleanupPeriodDays` setting adds an age limit in days. It belongs in user or managed settings and accepts a whole number from `0` upward. The default, `0`, means no limit. Amara adds this to `~/.claude/settings.json`:

```json
{
  "desktopSessionCleanupPeriodDays": 90
}
```

She needs Claude Desktop v4.16336.0 or later for the limit to cover sessions that the Code tab still lists. A transcript must also be older than `cleanupPeriodDays` before Claude Code deletes it.